A woman who runs a café and sells beans wholesale asks which of her products earn the most. The list that comes back from QuickBooks shows her wholesale coffee line and little else, even though the till takes money all day.

Trap 5 of the QuickBooks report traps file in Anthropic's Small Business plugin (`small-business/shared/quickbooks-report-traps.md` in the anthropics/knowledge-work-plugins repository) describes this gap. The call `qbo_accounting_get_sales_by_product_summary` can cover only a fraction of a company's revenue. Income booked without product detail never appears in it, and the file names deposits, journal entries and café takings as examples. That money is invisible to every product-level view. Her product list is therefore a picture of the sales that carried a product, and the way to see how much is missing is to compare its total with income on the profit-and-loss report (P&L) for the same period.